**I have to file a ticket with the team that runs our outbound proxy ahead of a self-hosted Claude Managed Agents upgrade (we're on a release older than 0.16.0). What exactly should I ask them for?**

Upgrades from 0.16.0 or earlier call for two requests, depending on what the proxy does to model calls.

First, if it adds `cache_control` to model calls, ask them to turn that behavior off, because calls from the new release can fail otherwise.

Second, if it filters requests to the Claude API, ask them to allow the `anthropic-beta` header and the `thinking.block_binding` field. Both need to get through. Should the team be unable to allow them, you have a fallback on your own side: turn off earlier thinking in your deployment.